A bike-share operator has one Claude workspace for its rider help bot and another for a fleet-repair assistant. The infrastructure lead wants the company's own encryption key tied to the help bot alone, and asks whether this was a required setup step that someone skipped.

Nothing was skipped. In Anthropic's customer-managed encryption key (CMEK) setup on AWS, limiting an AWS KMS key to specific workspaces is optional. The key policy from setup lets every workspace in the Anthropic organization use the key.

To narrow it, the lead adds a condition to the key policy that names the allowed workspaces, each by its compartment ID. The condition goes into the `AllowAnthropicCMEKCrypto` statement, and an unlisted workspace then can't use the key. The help bot's compartment ID belongs in the policy before the key is attached to that workspace. A key that already protects data needs one more statement.